`period_to_date_spend` tells a Claude Enterprise admin what a member has spent since the current `period`, the recurring enforcement window, began. The Spend Limits API returns it as a string in minor units of the billing currency (cents for USD), and it might have a fractional part, as in `"41280.125"`. When the spend reading is temporarily unavailable, the field might show `"0"`. For that reason it is an informational figure and should not be treated as transactional.